A security analyst at a retailer wants to control which marketplaces employees can add from git repositories. He knows that Claude Code in a Cowork session never fetches server-managed settings from the claude.ai admin console, so he considered asking staff by email to avoid unapproved repositories.

No honor system is needed. The admin console's `strictKnownMarketplaces` and `blockedMarketplaces` lists are applied by claude.ai itself. The check happens when anyone adds a marketplace from a git repository on claude.ai, or from Cowork's **Customize** or **Plugins** page. It holds wherever the Cowork session runs: on the user's machine, in a full VM sandbox, or as a remote session on an Anthropic-managed VM. The analyst should set the two lists in the admin console, and claude.ai enforces them at the moment a marketplace is added in those places.